**`check_scope` in the FastAPI scope-enforcement example**

`check_scope` is a Python/FastAPI function in `smart-auth.md`, part of the fhir-developer skill in Anthropic's Claude for Healthcare plugin. It relies on `parse_smart_scopes`, which matches SMART scopes by regex, converts v1 permissions to v2 letters and collects them per resource. `check_scope` unions a resource type's permissions with the `*` wildcard's and raises HTTP 403 if the required letter is absent:

```python
async def check_scope(request: Request, resource_type: str, action: str):
    """Verify the token has required scope for the action."""
    token_scopes = request.state.token_scopes
    permissions = parse_smart_scopes(token_scopes)

    action_map = {'create': 'c', 'read': 'r', 'update': 'u', 'delete': 'd', 'search': 's'}
    required = action_map.get(action, action)

    allowed = permissions.get(resource_type, set()) | permissions.get('*', set())

    if required not in allowed:
        raise HTTPException(status_code=403, detail=f"Insufficient scope. Required: {resource_type}.{required}")
```